A bookkeeper whose client is a travel vlogger has been asked whether Claude, connected to a creator research service, has anything that deals with what videos earn. She scans the tool names before answering.

In the Claude marketplace listing for the vidIQ connector, two tools have "earnings" in their names:

```
vidiq_video_earnings_estimate
vidiq_earnings_calculate
```

The first is named as an estimate for a video, and the second is named as an earnings calculation. They are separate entries in the tool list, so her answer to the client is that vidIQ lists two earnings tools.

While scanning, she also notes two more entries in the same vidIQ list:

```
vidiq_balance
vidiq_submit_feedback
```

All four carry the `vidiq_` prefix shared by every tool that the connector lists.